Signing in from a terminal to a self-hosted Claude Managed Agents server relies on an application identified by its client ID. Only one of the configured OpenID Connect issuers can supply that ID, and nothing is preset. Put it in `login_client_id` within that issuer's `auth.issuers` entry. Unless other scopes are named, the login asks for `[openid]`. To request a different set, list the scopes in `login_scopes`, which works only together with `login_client_id`.